Which of your server's decisions produced a particular denial in the Activity Feed? A team running Inference hooks, a Claude Enterprise-only feature, answers this with a join. On one side are the `inference_hooks_request_denied` activities that Anthropic records for denials. On the other side are the verdicts that the team's AI security server saved as it returned them. The value shared by both sides is the one the server sent back with its verdict, so take it from the activity and look up the stored verdict by it. That field is `reference_id`.